**Why a Claude agent keeps status as data and context as prose**

Information that a long-running Claude agent saves between sessions comes in different kinds, and each kind suits a different medium. Test results and task status have fixed fields, so they belong in JSON or another structured format, which makes the schema requirements explicit to Claude. Anthropic's sample tracker shows the shape:

```json
{
  "tests": [
    { "id": 1, "name": "authentication_flow", "status": "passing" },
    { "id": 2, "name": "user_management", "status": "failing" },
    { "id": 3, "name": "api_endpoints", "status": "not_started" }
  ],
  "total": 200,
  "passing": 150,
  "failing": 25,
  "not_started": 25
}
```

This file, `tests.json`, works at two levels. The `tests` array gives every entry an `id`, a `name` and a `status`, while four top-level counts summarize the suite.

General progress and context fit no schema, and freeform text handles them well. The companion file `progress.txt` reads:

```text
Session 3 progress:
- Fixed authentication token validation
- Updated user model to handle edge cases
- Next: investigate user_management test failures (test #2)
- Note: Do not remove tests as this could lead to missing functionality
```

The notes record completed fixes, choose a next step and repeat a standing rule. The phrase "test #2" ties the prose to the entry with `"id": 2`, whose status is `failing`. Git is the third medium, supplying a history of what has been done along with checkpoints that can be restored.

Ask for the habits behind these records directly in the prompt: Claude should keep track of its progress, concentrate on incremental work, and complete components efficiently before moving on to the next.